**claude.ai skill syncing interval in Claude Code 2.1.293**

claude.ai skill syncing in Claude Code checks periodically for changes to skills. Version 2.1.293, released on October 7, 2026, changed how often that check runs while no session is in use: about every 40 minutes, where it had been every 10. The longer interval was stated only for that idle condition, and the 40-minute figure was given as approximate.